A Windows administrator whose Claude Code managed settings stopped applying after an upgrade to version 2.1.75 (March 13, 2026) should check which folder holds the file. That release included a breaking change: it dropped the deprecated fallback under `ProgramData`. The file name `managed-settings.json` is the same in both locations, but the parent folder differs.

```
Removed: C:\ProgramData\ClaudeCode\managed-settings.json
Use:     C:\Program Files\ClaudeCode\managed-settings.json
```